**Sticky routing excludes thread continuations**

Sticky routing is the server-side fallback behavior (Claude API, beta) that sends later requests in a conversation straight to a fallback model that already answered, bypassing the requested model. It has a firm exception for message threads. A request that continues a message thread never starts sticky routing, and it never uses it either.